A hospital foundation's office manager, an Owner of its Claude Team organization, opens a fundraiser's submitted plugin and wants to let it through, but she can't select the button that accepts it.

The security scan is the thing to check. When reviewing a request to publish a plugin in a Claude Team or Enterprise organization, **Approve** can't be selected while the request's security scan is pending, or when the scan failed or couldn't run.

The review itself has three steps. She goes to **Requests** in **Organization settings** and opens the request to see what the member submitted. She selects **Approve** or **Deny**. On approval she chooses the plugin's availability, meaning whether it is hidden, available for members to install, installed for everyone, or required. On denial she enters a reason. Under **Requires review**, other members get nothing until approval happens.